**`anthropic.APIStatusError` and `stop_reason` cover different cases (Python)**

`anthropic.APIStatusError` is the exception that Anthropic Python SDK code catches for failed Claude API requests, those with 4xx or 5xx HTTP status codes. Such failures carry error details instead of a message. `stop_reason` belongs to successful responses and explains why generation ended. Since the two are distinct, each gets its own handling.

```python
client = anthropic.Anthropic()

try:
    response = client.messages.create(
        model="claude-opus-5-6",
        max_tokens=1024,
        messages=[{"role": "user", "content": "Hello!"}],
    )
    if response.stop_reason == "max_tokens":
        print("Response was truncated")
except anthropic.APIStatusError as e:
    match e.status_code:
        case 429:
            print("Rate limit exceeded")
        case 500:
            print("Server error")
```